Priya maintains the internal tooling for a logistics company. Her script grants more budget to colleagues who asked for it after hitting their spending cap, and one night it logs nothing more helpful than "403". She wants to know which named failures the call can produce before she writes a handler.

Her script calls the Claude API's Approve Spend Limit Increase Request endpoint, one of the beta organization endpoints:

```
POST /v1/organizations/spend_limit_increase_requests/{spend_limit_increase_request_id}/approve
```

This endpoint has exactly one error code of its own: `sandbox_egress_restricted`, which comes with HTTP status 403. The code is the value of `error.details.error_code` in the response body, so Priya's handler reads that field and compares it with `sandbox_egress_restricted`. She keeps a default branch as well, because any Claude API method can also return the general HTTP errors.